**The sample financial table in fsi-strip-profile**

The fsi-strip-profile skill, in the investment-banking plugin of Anthropic's anthropics/financial-services repository, includes an example PptxGenJS financial table. Its header row is bold, with white text (`'FFFFFF'`) on a `'003366'` fill. The body is Arial 10pt with a 0.5pt `'CCCCCC'` border, middle vertical alignment and three column widths set by `colW`. Sample rows cover Revenue, YoY Growth, EBITDA, EBITDA Margin, EPS, Market Cap and EV/EBITDA.

```javascript
fontFace: 'Arial', fontSize: 10,
border: { pt: 0.5, color: 'CCCCCC' },
valign: 'middle',
colW: [1.8, 1.25, 1.25]
```